**Type-safety style notes for anthropic-sdk-typescript**

The style notes in the CLAUDE.md of anthropic-sdk-typescript set several TypeScript preferences. Private members use `#name`, not the `private` keyword. Functions return `unknown`, not `any`. Unions are narrowed with the discriminator, not with a structural cast, and `as never` and `as unknown as` casts are avoided unless absolutely necessary. When the type checker is the one that is wrong, the notes call for `@ts-expect-error` with a reason rather than `@ts-ignore`, so that the suppression fails when it is no longer needed.